**Overnight batch is running and Google Cloud KMS just became unreachable. Should I resubmit?**

I'm new to batches and worried that everything in flight is already dead.

**Answer:** You don't have to resubmit yet. When the key management service holding a Claude Platform workspace's customer-managed key (CMEK, the encryption key you hold yourself) can't be reached, the Message Batches API retries the failing requests for you. It keeps going until your key is available or the batch expires, so put your effort into restoring access to Google Cloud KMS before expiry.

The Messages API differs: it returns a 503 error with the code `cmek_key_unreachable`, and the retry is yours to make. CMEK is available through Enterprise Frontier Safeguards (beta) or Enterprise Data Controls.